**I figured any zero data retention agreement exempts us from the Claude Opus 5.6 retention rule. True?**

Not for every agreement. Claude Opus 5.6 requires 30-day data retention unless your organization is eligible to use it with zero data retention (ZDR), and the outcome depends on which arrangement you have.

An organization on standard data retention sees no change. One under Enterprise Frontier Safeguards ZDR can use Claude Opus 5.6 within that arrangement. All other ZDR arrangements count as Legacy ZDR, where access varies: some organizations can't use the model under it, and some must first get approval or accept terms. If you're on Legacy ZDR, confirm your eligibility before moving any traffic, because a Claude API request that doesn't meet the requirement returns a 400 error.